**Q: No Connect button for our connector in Claude's auto-connect setup. What are we missing?**

Check the scope. Express admin setup for Enterprise Managed Auth (Claude Team and Enterprise plans) lets an administrator register a trusted issuer from Claude, and it needs `ema_issuer:manage`. That scope allows turning on Enterprise Managed Auth and setting the trusted issuer for one workspace. Claude shows the **Connect** button when the scope appears in `scopes_supported` in your authorization server metadata, alongside your other scopes:

```json
{ "scopes_supported": ["ema_issuer:manage"] }
```

If you'd rather not advertise the scope, email `mcp-review@anthropic.com` to have your listing marked instead.